Research should come before planning, and one startup CTO called that the most important thing in his process. As of November 2025 he had Opus 4.1 write a large research document while subagents studied several parts of the codebase in parallel, then had Opus 4.1 draft a phased plan in Markdown that he adjusted manually or through chat. Sonnet 4.5, which he called "absolutely killer" at implementing these plans, then built each phase. This was the Claude Code workflow of Ambral's Jack Stettner.